A Tasklet agent might make dozens or hundreds of tool calls to finish a single task, according to Anthropic's case study on the company. Those calls can include reading an email, looking up a contact in a CRM, drafting a reply, checking a calendar and updating a spreadsheet. With that many steps, the case study notes, a small reliability gap at each one turns into a large gap in success rate across the full workflow.